# Lab exercise: watching events arrive from the Python tool runner

**Goal.** Learn what one iteration of a streaming tool runner gives you. The tool runner is a beta helper in the Claude Python SDK that runs your tools when Claude calls them, handles the request/response cycle, and keeps conversation state.

**Setup.** You need a tool named `calculate_sum`, defined with the `@beta_tool` decorator, type hints and a docstring.

**Step 1.** Create the runner with `stream=True`, then type in the two loops:

```python
client = anthropic.Anthropic()
# calculate_sum is defined above with @beta_tool
runner = client.beta.messages.tool_runner(
    model="claude-opus-5-6",
    max_tokens=1024,
    tools=[calculate_sum],
    messages=[{"role": "user", "content": "What is 15 + 27?"}],
    stream=True,
)

for message_stream in runner:
    for event in message_stream:
        print("event:", event)
    print("message:", message_stream.get_final_message())

print(runner.until_done())
```

**Step 2.** Run it and look at the order of the output. Lines beginning with `event:` appear while a turn's response is being produced. A line beginning with `message:` follows once the inner loop for that turn has finished. The last line comes from printing `runner.until_done()`.

**Questions.**

1. *What type is `message_stream`?* A `BetaMessageStream`. With streaming on, that is what the Python runner returns on each pass of the outer loop.
2. *Why are there two loops?* The outer one walks through turns and the inner one walks through the events of a single turn. Without streaming you would wait for the whole response of each turn; with it, your code handles that response piece by piece.
3. *How do you get a turn's complete message?* Call `get_final_message()` on the stream, which returns the accumulated message. The TypeScript SDK's counterpart is `await messageStream.finalMessage()`.